A university lab has a Python pipeline that asks Claude to summarize astronomy paper abstracts. The graduate student who inherited it has been told to move it to the October 2026 revision of the API, and needs to know which number to put in the dependency list.

That number is 2.0.0. Version 2.0.0 of the Python `anthropic` package is the first to use Claude API version `2026-10-21`. An Anthropic SDK sends requests with the API version that was current when its major version came out, so upgrading the package is how Python SDK code switches over.

The student also updates the pipeline for the breaking changes, makes the edits the new SDK version needs, and tests before releasing everything together. One condition applies on Amazon Bedrock: `2026-10-21` is available there only for Claude 4.7 and later models, so calls to 4.6 or lower stay on the current SDK version.